A developer at a design-tools company copies a ready-made weekly research agent so that digests land in the team's Notion workspace. Before deploying, she reads through the files to see what is filled in and what is blank.

She is looking at the Field monitor quickstart for Claude Managed Agents, and two places are worth comparing. The agent definition declares the Notion MCP server in its frontmatter:

```yaml
mcp_servers:
  - name: notion
    type: url
    url: https://mcp.notion.com/mcp
```

The deployment, named "Weekly field digest", ships with its `vault_ids` field present but set to an empty list:

```yaml
name: Weekly field digest
vault_ids: []
```

So the template as provided names the Notion server on the agent side and lists no vault IDs on the deployment side. If her copy shows `[]`, nothing was lost in copying, because that is the shipped value.